best-practices.md is a reference file belonging to the earnings-analysis skill, which is part of the earnings-reviewer agent plugin in Anthropic's GitHub repository anthropics/financial-services. Its path is `plugins/agent-plugins/earnings-reviewer/skills/earnings-analysis/references/best-practices.md`. The document, titled "Best Practices, Examples, and Quality Guidelines", supports the writing of quarterly earnings update reports. It contains good and bad example headlines, ten tips for success, a list of common mistakes to avoid and quality control checklists to verify before a report is delivered.